**The four actor types on a Bedrock agent resource**

An IAM user, a person, an IAM role and a root user are the four kinds of actor that the Anthropic Terraform provider models for the creator of a Managed Agents agent on Amazon Bedrock. Each kind has its own read-only nested attribute, in that order `iam_user_actor`, `person_actor`, `role_actor` and `root_user_actor`. On the `anthropic_beta_bedrock_agent` resource, the attribute that groups them is `created_by`.